**One word, "region", meaning two things**

Two engineers at a board-game marketplace are filling in a setup checklist for their new Claude integration, and one row simply says "region". One of them reads it as the place where the model does its computing. The other reads it as the place where stored data sits. They can't agree on what to enter.

Both readings exist on Claude Platform, as two controls under the name data residency. Inference geo is the control for where model inference runs. Workspace geo is the control for where data is stored at rest. The checklist row should be split in two, with one line for each term. When someone later asks where requests are processed, inference geo is the relevant control, and when the question is about storage, it is workspace geo.